**Q: I'm prepping a product owner for an AI impact assessment with Anthropic's claude-for-legal plugin. Will Claude ask how far along the rollout is, and what should they have ready?**

A: It will. The `aia-generation` skill in the AI Governance plugin has Claude ask about three things during intake. On stage, the question is whether the system is "(a) proposed and not yet built, (b) in pilot, (c) live in production, or (d) live and scaled". On scale, Claude asks roughly how many individuals are affected per month or year and how long the system has been running. On history, it asks whether the system has been assessed before and whether it has produced decisions that were challenged, appealed or reversed.